`text_stream` and `get_final_message()` belong to the same `stream` object in the Claude API Python SDK, so one request can use both. Iterating `stream.text_stream` gives the text chunks for display. Once the loop ends, `stream.get_final_message()` returns the full message. Both steps sit inside the same `with client.messages.stream(...) as stream:` block, where `client` is the SDK client.

```python
with client.messages.stream(
    model="claude-opus-5-6",
    max_tokens=64000,
    messages=[{"role": "user", "content": "Hello"}]
) as stream:
    for text in stream.text_stream:
        print(text, end="", flush=True)

    final_message = stream.get_final_message()
```